# Worked Example: Writing a Better Request for `/feature-dev`

Suppose a developer wants to add caching to an application, and the change will span several files and need a design choice. The README of Anthropic's Feature Development Plugin (`feature-dev`) for Claude Code recommends the plugin for this kind of work: new features touching multiple files, features needing architectural decisions, complex integrations with existing code, and features with somewhat unclear requirements.

A short request leaves a lot open. The README's example for Phase 1 (Discovery) shows the result:

```
You: /feature-dev Add caching
Claude: Let me understand what you need...
        - What should be cached? (API responses, computed values, etc.)
        - What are your performance requirements?
        - Do you have a preferred caching solution?
```

The README's tips state the trade plainly: "More detail = fewer clarifying questions". The developer could therefore say at the start what should be cached and which constraints apply. The same advice covers Phase 3 (Clarifying Questions) when it asks too much: be more specific in the initial request and supply constraint context upfront. If the developer truly has no preference on a point, the README suggests replying "whatever you think is best".

Once the `code-explorer` agents report in Phase 2, the developer reads their output, because the README says agents provide valuable insights about the codebase. It also suggests using the plugin for learning, since the exploration phase teaches users about their own code. The developer then continues through every remaining phase, following the tip not to skip any: each phase builds on the previous one and serves a purpose.